Files API use on self-hosted Claude Managed Agents 0.20.0 requires four steps before an older release is redeployed, all while 0.20.0 keeps running. Stop giving agents work. Let sessions finish. Download the outputs that you need, since the old release can't serve them. Last, have clients stop sending the `self-hosted-files-2026-12-09` beta, because the old release can refuse it.